**Spot the errors: a manual MCP tunnel setup with three faults**

The snippets below are meant to install an MCP tunnel on Claude Platform (research preview) with the Helm chart, version 2.1.0, without programmatic access, routing to the sample MCP server. Find three faults before reading on.

```bash
kubectl -n mcp-tunnel create secret generic mcp-tunnel-token \
  --from-literal=token='eyJ...'
kubectl -n mcp-tunnel create secret generic proxy-cert \
  --from-file=tls.crt=data/tls.crt \
  --from-file=tls.key=data/tls.key
```

```yaml
setup:
  enabled: false
external:
  tunnelTokenSecretName: mcp-tunnel-token
  serverCertSecretName: mcp-tunnel-cert
gateway:
  config:
    routes:
      echo: http://hello-mcp:9000
```

**Fault 1: the key `token`.** The chart reads fixed keys, and for the token Secret that key is `tunnel-token`. The flag should be `--from-literal=tunnel-token='eyJ...'`. The certificate Secret's keys, `tls.crt` and `tls.key`, are already right.

**Fault 2: the name `proxy-cert`.** Secret names are configurable, so the name itself is allowed, but the values file points at `mcp-tunnel-cert`. Create the Secret as `mcp-tunnel-cert`, or change `external.serverCertSecretName` to `proxy-cert`.

**Fault 3: no tunnel domain.** A manual values file needs `gateway.config.tunnel_domain` alongside the two `external` names, the routes and `setup.enabled: false`. Starting from the defaults gives you the file to edit: `helm show values oci://us-docker.pkg.dev/anthropic-public-registry/charts/mcp-tunnel --version 2.1.0 > values.yaml`.

**Two further checks.** The Secrets live in the `mcp-tunnel` namespace, and `kubectl create namespace mcp-tunnel --dry-run=client -o yaml | kubectl apply -f -` creates it or changes nothing if it is there. The `echo` route is correct for the sample server, but it targets an in-cluster Service. Certain managed Kubernetes distributions allocate Service addresses outside the standard private ranges, and then `gateway.config.upstream.allowed_ips` has to be added for upstream IP validation.